**Building a year-end appeal from gift records and one story**

Two inputs form the basis of a year-end appeal drafted by Claude: the nonprofit's gift records and a single program story, used with the agreement of the person it describes. When the draft comes back, the user looks for numbers or stories that weren't in the material provided. Anything of that kind is removed unless Claude can point to where it came from. The skill to use in Claude Cowork is `/donor-and-funder-relations`, from Claude for Nonprofits.